# How to notice a failed EFS customer-owned S3 bucket

This how-to applies to workspaces that use Enterprise Frontier Safeguards (EFS, in beta) on Claude Platform and keep Sealed Safety Data in an Amazon S3 bucket that the customer owns.

**1. Watch the bucket itself.** While you send requests, look for new objects under `slab/` or `safeguards-data/slab/`. Traffic that produces no new objects there is the signal to act on. Don't wait for a failure email.

**2. Read the status as a second signal.** The Admin API returns it, shown here with the Python SDK:

```python
import anthropic

client = anthropic.Anthropic()

storage = client.beta.organization.external_storage.retrieve(
    "estrg_01SDCCSbTxrXDpWc1phhtcfK"
)

print(f"status: {storage.status.type}")
```

For `available`, `active`, and `draining` buckets, `status` also carries `healthy` and `last_checked_at`. A daily check that reaches no result leaves both unchanged, so `healthy` can remain `true` for a broken bucket. The status can't be your only alarm.

**3. Rule out a recent change.** If you picked this storage destination for the workspace within the last few hours and both prefixes are still empty, the selection might not have taken effect yet.

**4. Don't use request errors as the trigger.** A workspace whose bucket is unwritable keeps serving requests for a grace period of up to 24 hours, and only afterward might Anthropic refuse them. An alert built on refusals could fire a day late.

**5. Treat a confirmed gap as urgent.** Anthropic's write retries last for a limited time, and Anthropic-managed storage isn't used as a fallback for the Sealed Safety Data. Begin restoring the bucket or its IAM roles as soon as you confirm the failure.